The key file is clearly sitting in `data/`, yet the proxy container for a language-tutoring app cannot open it. The developer created it on the host with `openssl` a few minutes earlier, while linking a vocabulary MCP server to Claude.

File ownership is the cause. In the manual Docker Compose flow for MCP tunnels on Claude Platform (research preview), the proxy runs as the non-root UID `65532` and sees `./data` through a bind mount, meaning a host directory exposed inside the container. The key belongs to a host user, and the container cannot open a host-owned file unless the world-read bit is set. The reference steps fix this right after the certificates are generated:

```bash
chmod 644 data/tls.key
```

The proxy can then load the key from `/data/tls.key`. This is a reference approach, and each organization is responsible for adapting it to its own security requirements.